`system_changed`, `tools_changed`, `multiple`, `blocks_removed`, `blocks_replaced` and `blocks_modified` are `kind` values in a Claude API preserved-thinking diagnosis. Each says what differed in the conversation ahead of a replayed `thinking` block and accompanies a `pattern` word naming the cause:

- `system_changed`: `system_rerendered`
- `tools_changed`: `tool_set_changed`, `tool_schema_changed`
- `multiple`: `system_and_tools_changed`
- `blocks_removed`: `rolling_truncation`, `tail_kept`
- `blocks_replaced`: `compaction_summary`
- `blocks_modified` or `blocks_removed`: `first_message_rewritten`

Several patterns share a kind, so the kind groups breaks by the changed part of the request.